**Error codes of Update External Key**

Update External Key, the Claude API endpoint at `POST /v1/organizations/external_keys/{external_key_id}`, has two specific error codes. `external_key_in_workspace_policy` comes with HTTP status 400, and `sandbox_egress_restricted` comes with HTTP status 403. Each one is the value of `error.details.error_code` in the response body. The endpoint can also return the general HTTP errors that any Claude API method can return.